Giving an agent a directory of memories that it can read from and write to during a session is done by attaching a store to that session via `resources[]`, which mounts the store as a directory. The object being attached is a named, workspace-scoped container for agent memories. In the Anthropic Terraform provider's documentation for `anthropic_beta_memory_store`, this container is called a `memory_store`.